Effort reaches four things on Claude Fable 5.2 and largely misses a fifth. It sets the amount of thinking, the number of tool calls, the time a turn takes, and the tokens used. It has little effect on how long the assistant's response is. To make replies briefer or fuller, or to shift their tone, change the prompt. Because the two controls cover different ground, tune the effort level alongside your prompt.